A data analyst runs a nightly script that pulls Zoom reports, and this morning it failed. She messages a colleague that the call "didn't work" and asks what he needs from her.

The checklist in the rest-api skill of the Zoom plugin, a partner-built plugin in Anthropic's knowledge-work-plugins repository, places two such details among the questions to ask first when triaging a Zoom REST API failure. One is the exact error, made up of three parts: the HTTP status, the Zoom error `code`, and the Zoom error `message`. The other is the list of scopes currently on the token, together with whether those scopes match the endpoint being called.

So she sends the status, `code` and `message`, lists the token's scopes, and checks them against the reports endpoint. Scopes that were not granted or not activated are among the checklist's common causes of "does not contain scopes".